**How to register ELA content in lesson.json with k12-lesson-plan-creation**

When the `k12-lesson-plan-creation` skill from the anthropics/k12-teacher-skills repository reaches Step 5 (Output) of its SKILL.md, it tells Claude to do two things for an English language arts lesson: register content under `shared` in `lesson.json`, and compose the `documents[]` array. Documents pull registered content in with `from_shared`. Part of the registration work runs as follows.

1. Set the subject. `shared.subject` takes the value `"ELA"`.

2. Record the standard. The CCSS-ELA standard goes verbatim into `shared.standard_code` and `shared.standard_text`.

3. Register the anchor task. The anchor text or the shared writing prompt becomes `shared.anchor_task`. Its `teacher` field explains how to introduce the text or read it aloud. Its `student` field gives the task as the student reads it, and it is null when the launch is purely oral.

```
{teacher: <how to introduce/read it aloud>, student: <the task as the student reads it,
  or null when the launch is purely oral>}
```

4. Number the questions. Every text-dependent question and every writing task gets its own key, running from `shared.q1` to `shared.qN`. The prompt sits in `student`, and an optional `teacher` field can describe what a strong answer cites.

```
{student: <prompt>, teacher?: <what a strong answer cites>}
```

5. Fill in the supporting lists. `shared.vocabulary`, `shared.misconceptions` and `shared.look_fors` are written to the schema in `references/lesson-json.md`; the ELA reference points there for their shape. Look-fors are the specific student behaviors a teacher watches for while students work.

For the observation template, the ELA reference gives no separate layout and reuses the math one from `references/math.md`.